Three tools, named `get_user_info`, `search` and `fetch`, make up the tool list of one meeting-focused entry in the Claude marketplace. That entry is Otter.ai, and the tools are offered by Otter's MCP Server. The listing describes the server as an integration with Otter.ai's meeting intelligence platform that provides access to full transcripts, summaries and action items.